After a weekend open house, a yoga studio owner, Aiko, has a sign-up sheet with 25 phone numbers and wants them added to her messaging list. She also wants to know how well texts to her regulars get through.

The Sent connector for Claude, which manages customer messages on SMS, WhatsApp and RCS, creates contacts from phone numbers, with a limit of 10 per call. Aiko's 25 numbers therefore need at least three calls. The connector can also list, view and delete contacts, and it checks message counts and success rates by channel. Its contact tools are `contacts.create_many`, `contacts.list`, `contacts.get`, `contacts.delete` and `contacts.message_summary`.